**Q: For the GitHub side of sentry-autofix, I'm thinking a fine-grained token limited to one repo, with no Workflows access. Is that what it expects?**

That matches. The sentry-autofix quickstart in anthropics/claude-quickstarts, built on Claude Managed Agents, asks for a fine-grained token for that one repository, with Contents and Pull requests set to read and write and the Workflows permission left off. The repository has a requirement too: its default branch needs a ruleset that requires a pull request. The server checks at startup that an active ruleset does this for `GITHUB_BASE_BRANCH` and exits if none does, because the sandbox can push. A classic branch protection rule is not accepted, since it exempts repository admins by default.